Hollis owns a candle business and writes his own order scripts in the evenings. He has installed a Claude plugin for his shipping provider's API, but he is staring at an empty prompt box with no idea how to phrase a first request.

The listing for the Voila API plugin in the Claude plugin marketplace suggests five prompts to try:

- "Create a shipment using Smart Shipping to a UK address"
- "How do I set up webhooks for tracking updates?"
- "Show me how to authenticate with the Voila API"
- "List available courier services and pricing for my parcel"
- "Help me integrate Voila with Mintsoft"

Smart Shipping, named in the first prompt, is the workflow with automatic courier selection. The five are examples only, because the listing says installed users can ask Claude about any Voila API operation. Hollis starts with the authentication prompt.